**What can I do with individual memories in a Claude Managed Agents memory store, and where are the endpoints?**

The beta Memories API gives you five operations on the memories in a memory store: create a memory, list memories, retrieve a memory, update a memory and delete a memory. Every one of them sits under a single base path, with the store's ID filled in:

```
/v1/memory_stores/{memory_store_id}/memories
```

Create and list use that path as it stands. Retrieve, update and delete act on one memory, so they add `/{memory_id}` to the end. In all five cases the request names the memory store through `memory_store_id` in the path.